Gareth, a freelancer juggling several clients, keeps a scratch file of prompts he has typed into Claude Code so he can paste them again. Claude Code's history search replaces much of that. Pressing Ctrl+R in the classic renderer opens an inline search that covers prompts from all projects.

Its keys come from the `HistorySearch` keybinding context. Another Ctrl+R (`historySearch:next`) jumps to the next match. Escape or Tab (`historySearch:accept`) accepts the selection, Enter (`historySearch:execute`) executes the selected command, and Ctrl+C (`historySearch:cancel`) cancels the search. Escape is the one to watch, since here it accepts and does not cancel.

The accept, cancel and execute actions take effect only in the classic renderer's inline search. In fullscreen rendering, Ctrl+R opens a search dialog instead. Gareth can remap the actions in `~/.claude/keybindings.json`.